Per-run prices reported for Anthropic's internal defect-search benchmark are the platform's list cost of that run's Claude Managed Agents sessions, meaning tokens with prompt caching plus session runtime. An extra check on tool calls, part of the evaluation's safety setup, is excluded. Five runs of Claude Opus 5.5 at `high` effort were handled differently: they were priced only from their token counts, at 5-minute cache prices, because each ran partly with the 1-hour cache duration, whose cache writes cost more.